**Where guessing a Claude API exception name goes wrong**

Most exception names in the Anthropic SDKs follow a pattern. Python, TypeScript and Ruby end a name in `Error`, Java and PHP end it in `Exception`, and C# also adds an `Anthropic` prefix. Four cases break the pattern, and they are best memorized.

1. **Invalid or missing API key (401).** Starting from `AuthenticationError` in Python, TypeScript and Ruby, the pattern correctly gives `AuthenticationException` for PHP. It fails for Java, which raises `UnauthorizedException`, and for C#, which raises `AnthropicUnauthorizedException`.

2. **Not allowed for this credential (403).** `PermissionDeniedError` in Python, TypeScript and Ruby becomes `PermissionDeniedException` in both Java and PHP. Only C# changes the word, to `AnthropicForbiddenException`.

3. **Server-side responses (500 and above).** Python, TypeScript and Ruby raise `InternalServerError`, and Java and PHP raise `InternalServerException`. The C# class is named after the status range: `Anthropic5xxException`.

4. **Network failures with no response.** `APIConnectionError` serves Python, TypeScript and Ruby, and PHP follows with `APIConnectionException`. Java switches to `AnthropicIoException`, taking a prefix that its 401, 403 and 5xx classes lack. C# writes `AnthropicIOException` with a capital "IO", which is the only difference from the Java name and an easy slip for someone who works in both languages.

Across these four cases PHP never departs from the pattern, Java departs for 401 and network failures, and C# departs in all four. The first two cases are not retryable, while the last two are, so they belong in separate clauses of a handler.